A data analyst runs a nightly shell script that attaches a spreadsheet export to a Claude session from the command line. The script spells out the kind of resource on every call. Before upgrading the `ant` CLI to 2.0.0, which uses Claude API version `2026-10-21`, she wants to know whether that flag will break the job.

The flag is safe. In v2 of the CLI, `--type` is optional on the beta command `ant beta:sessions:resources add`. Its only possible value there is `file`, so v2 sends that value automatically when the flag is absent. Commands that still pass `--type file` keep working, so this flag needs no edit in her script. New commands that she writes for v2 can simply omit `--type`.